**Decision guide: which version of Anthropic's TypeScript AWS package do you need?**

The AWS package in Anthropic's TypeScript SDK repository (`packages/aws-sdk` in `anthropic-sdk-typescript`) gained features release by release during 2026. To choose a minimum version, list what your application uses, find the release that introduced each item, and take the highest number.

- **You plan to use middleware with the client.** Client support for middleware was added in 0.4.0 on 2026-06-05.
- **You send a workspace ID with requests.** On 2026-09-04, version 0.7.0 extended support for sending a workspace ID to more endpoints.
- **You work with `execution_identity` on Managed Agents agents.** That addition came with 0.8.0, dated 2026-10-14.
- **Your application uses message threads.** API support for them arrived in 1.1.0 on 2026-10-22.
- **Your code or tooling imports a package's `package.json`.** Version 1.2.0, released on 2026-12-09, added support for importing `package.json` from each package.

Consider two teams. The first only needs middleware and a workspace ID on the additional endpoints, so its candidates are 0.4.0 and 0.7.0, and the floor is 0.7.0. The second configures Managed Agents agents with `execution_identity` and also uses message threads. Its candidates are 0.8.0 and 1.1.0, which puts the floor at 1.1.0. Should that second team later want to import `package.json` from the package, its minimum moves up again, to 1.2.0.